**Reading the queries: what each `kubectl get` selects in the sandbox API move**

Three listing commands drive the move of self-hosted Claude Managed Agents to Agent Sandbox `v1beta1` on Google Kubernetes Engine (GKE). They differ in reach and purpose.

The first is a probe. Each resource name has `v1beta1` written into it:

```bash
kubectl -n cma get sandboxes.v1beta1.agents.x-k8s.io,sandboxclaims.v1beta1.extensions.agents.x-k8s.io,sandboxtemplates.v1beta1.extensions.agents.x-k8s.io,sandboxwarmpools.v1beta1.extensions.agents.x-k8s.io
```

What matters is the absence of an error, which is the signal to go on. A `conversion webhook` error during the first few minutes means try again.

The second uses `-A`, so it spans the cluster. It runs once for each of the four types (sandboxes, claims, templates and warm pools), prints a namespace and a name per line, and feeds them to an empty merge patch that stores the object as `v1beta1`:

```bash
kubectl get "$type" -A \
  -o jsonpath='{range .items[*]}{.metadata.namespace} {.metadata.name}{"\n"}{end}' |
  while read -r namespace name; do
    kubectl -n "$namespace" patch "$type" "$name" --type=merge -p '{}'
  done
```

If other applications use Agent Sandbox, migrate their objects before running it.

The third is a filter over ordinary Kubernetes objects in a single namespace. It keeps those whose first owner reference still names the old API and prints them as `kind/name`:

```bash
for object in $(kubectl -n cma get pvc,secrets,pods,services -o jsonpath='{range .items[?(@.metadata.ownerReferences[0].apiVersion=="agents.x-k8s.io/v1alpha1")]}{.kind}/{.metadata.name} {end}'); do
  kubectl -n cma patch "$object" --type=json -p '[{"op":"replace","path":"/metadata/ownerReferences/0/apiVersion","value":"agents.x-k8s.io/v1beta1"}]'
done
```

Repeat this one in each environment's namespace, so that deleting a sandbox doesn't strand its volumes and Secrets. When an admission policy refuses the Secret edits, drop `secrets,` from the list. From then on, each time a sandbox from before the move is deleted, delete the Secrets whose names start with `<sandbox-name>-nonce`, or its session can't get a new sandbox.